**Q: `claude doctor` complains about `sandbox.network.allowedDomains`. My domains are listed in settings. Why aren't they used?**

Managed settings have set `allowManagedDomainsOnly`, the network lock for Claude Code's sandbox. With it on, the `allowedDomains` entries in the file that the warning names have no effect. You'll see the warning in `claude doctor` and in `/status`; it mentions both `sandbox.network.allowedDomains` and `allowManagedDomainsOnly`, and includes this wording:

```text
only allowed domains (and WebFetch domain rules) from managed settings are honored
```

As that line says, the restriction reaches beyond the domain list: WebFetch domain rules also count only when they come from managed settings. This is the network counterpart of the filesystem lock, `allowManagedReadPathsOnly`, which does the same thing to `allowRead` entries.